**Three steps from a model's tool request to a result in MCP**

Once a language model asks for a tool, an AI application using the Model Context Protocol (MCP) has three things to do. First it finds the right MCP client, since the application holds one client for each server connection. Next it runs the tool asynchronously with the supplied arguments. Finally it places the returned content into the conversation. Written as Python pseudo-code, these steps use `app.find_mcp_client_for_tool`, `client.call_tool` and `conversation.add_tool_result`, and together they form the async function `handle_tool_call`:

```python
async def handle_tool_call(conversation, tool_name, arguments):
    client = app.find_mcp_client_for_tool(tool_name)
    result = await client.call_tool(tool_name, arguments)
    conversation.add_tool_result(result.content)
```